Release numbers such as 0.2.0 (2026-04-09) and 0.3.0 (2026-05-11) appear in a changelog kept for one module of the Anthropic Java SDK. These numbers belong to that module's own version sequence, and each entry lists the features that the release brought. The module in question is anthropic-java-aws, found in the anthropics/anthropic-sdk-java repository along with its separate changelog.